**Common MCP server startup problems**

Startup problems with Model Context Protocol (MCP) servers commonly fall into three groups. Path issues include an incorrect server executable path, missing required files and permission problems, and an absolute path for `command` in the client config is worth trying. Configuration errors include invalid JSON syntax, missing required fields and type mismatches. Environment problems include missing environment variables, incorrect variable values and permission restrictions.